The Claude Code workspace, which Anthropic creates automatically to hold an organization's Claude Code traffic on Claude Platform, has its own limit controls. Claude Code usage is rate-limited separately, and admins can cap how much of the organization's limits it takes under Rate limits in the Claude Console (`platform.claude.com/spending/rate-limits`). It also supports per-user monthly spend limits, a feature no other workspace offers.